**What did Anthropic announce for Claude Design in June 2026?**

On June 17, 2026, Anthropic posted an entry in the claude.com changelog titled "Claude Design now follows your design system." The entry was labeled Beta. Its summary named three things: Claude Design keeps to your components across projects, it supports edits on the canvas, and it hands off to Claude Code. A design system here means the shared set of components that a person or team builds with. The same entry also covered a new place for Claude Design in the Claude desktop app's sidebar, a new admin role for larger teams, and usage limits shared with the rest of a user's work in Claude.